**How do success and failure differ in shape for the tab commands in Claude's browser use tool? I'm writing one handler for all of them.**

They are mirror images. For `new_tab`, `switch_tab`, `close_tab`, and `list_tabs` in `browser_toolset_20260801`, a successful result's `content` is exactly one `browser_state` block, the structured report of open tabs, with no text or image beside it. The API writes the text Claude receives from that result, so your handler adds no confirmation of its own.

An error result reverses this: `content` holds ordinary error text that you write, the result is marked `is_error: true`, and there is no `browser_state` block. A shared handler therefore has two branches, block only or error text only, and never mixes them.